# Decision Guide: Choosing an Authentication Method for the Claude Code Base Action

A workflow step that uses `anthropics/claude-code-base-action`, the GitHub Action that runs Claude Code in GitHub Actions, has several ways to authenticate. The questions below sort them.

**Do you want to authenticate directly with the Anthropic API using a key?** Set `anthropic_api_key`, typically from a repository secret:

```yaml
anthropic_api_key: ${{ secrets.ANTHROPIC_API_KEY }}
```

**Do you have a Claude Code OAuth token instead?** The input `claude_code_oauth_token` accepts one as an alternative to an Anthropic API key:

```yaml
claude_code_oauth_token: ${{ secrets.CLAUDE_CODE_OAUTH_TOKEN }}
```

Both of these are static credentials.

**Would you rather avoid a static credential?** Use Workload Identity Federation. The action obtains the GitHub OIDC token belonging to the workflow, and the Claude Code CLI trades it for an access token that is short-lived. This route works only if the job has the `id-token: write` permission.

**Does your team run Claude through a cloud provider?** Three inputs select a provider, each with OIDC authentication and each set to `'false'` unless you change it:

| Input | Provider |
| --- | --- |
| `use_bedrock` | Amazon Bedrock |
| `use_vertex` | Google Vertex AI |
| `use_foundry` | Microsoft Foundry |

**Are you moving an existing step from a key or token to federation?** Delete the old input when you add the new ones. If `anthropic_api_key` or `claude_code_oauth_token` stays in place beside federation inputs such as `anthropic_federation_rule_id`, the static credential wins and the action does not use federation at all.